When a Claude Tag session draws on several Bundles that together hold many plugins, it stops loading them after the 200th. For example, two Bundles with 150 different plugins each offer 300 in total, yet the session loads at most 200. The cause is Claude Tag's session plugin limit, which is measured over all of a session's Bundles together. Developers who manage plugin lists through the Claude Tag API (beta, Claude Enterprise only) can therefore exceed it even when each Bundle stays under 200.